**Why Claude can't see a channel's messages from your DM after you invited it**

You invited Claude to a Slack channel, then asked about that channel's messages from a DM or a different channel, and Claude couldn't read them. This is how Claude Tag handles private channels: the invite allows work within the channel, while its contents stay unreadable from every other location. The fix is to go to the private channel itself and put the question to Claude there.